**Designing chat storage for a Claude Haiku 5.5 app. Is it enough to keep our own normalized message records and regenerate the request from them?**

That regeneration step is the part to be wary of. Claude Haiku 5.5 has preserved thinking: the Claude API ties every `thinking` block to the `system` prompt, `tools` and messages that came before it, and compares them with what you send later. For a persisted conversation, the question is what the replay draws on: the stored wire JSON (the messages as they were actually sent) or messages rebuilt from database or ORM objects. A lossy rebuild can alter turns already sent with no code visibly editing them, which loses the reasoning after that point or fails the request. Interior whitespace, `tool_use.input` values, tool-result text and image bytes all count as differences.